**Someone told me `budget_tokens` was removed from Claude Opus 4.6 and Claude Sonnet 4.6. True? What about Claude Mythos Preview?**

It's deprecated on those two models, which isn't the same as removed. Claude Opus 4.6 and Claude Sonnet 4.6 still accept extended thinking (thinking type `"enabled"` with a fixed `budget_tokens`), and both also support adaptive thinking and effort. Since extended thinking is marked deprecated on them, plan to move those requests to adaptive thinking and effort. Claude Mythos Preview supports the same three things: extended thinking, adaptive thinking and effort. Its model support carries no separate deprecation label, although extended thinking as a feature of Claude Platform is deprecated overall.